Ingrid has one small logging function that records what her coding agent does and then hands back an empty object. She plans to attach it to every event she can, including the one for creating a worktree.

Those attachments are hooks in the Claude Agent SDK: callbacks that run on agent events and return an output object. The usual advice is to return `{}` when a callback has no opinion, and her function follows it. The `WorktreeCreate` event asks for more. A `WorktreeCreate` callback must return `hookSpecificOutput.worktreePath`, meaning a `worktreePath` field inside `hookSpecificOutput`, the part of the output that controls the current operation. Since `{}` carries no such field, Ingrid needs a dedicated callback for `WorktreeCreate` that returns the path, or she should leave her logger off that event.